**How deep the HTTP conversion goes for `anthropic` 1.x**

One converted argument in the `Anthropic(...)` call does not finish a Python SDK upgrade from 0.x to 1.x. Anything the project authored to sit in the request path still refers to the old library until it is edited. Three kinds of code are worth searching for: transport subclasses such as `class TracingTransport(httpx.BaseTransport)`, authentication flows derived from `httpx.Auth`, and annotations on the functions listed in `event_hooks`. All of this middleware moves to `httpx2`, the maintained `httpx` fork behind SDK 1.x.